Structured outputs on the Claude API, which make Claude's response follow a schema, come with an additional system prompt. Claude receives it automatically, and its job is to explain the output format. The developer does not write this prompt, but it raises the request's input token count slightly, and those tokens cost the same as tokens in any other system prompt.